**Q: When I try to log in to the Claude Console with my work address, I get sent off to my company's own sign-in page. Why is that happening?**

That redirect is what happens when your organization has configured single sign-on (SSO) for the Claude Console. With SSO, the organization's own sign-in provider handles authentication. If you're a member of an organization that has set this up for the Console, you are redirected to your SSO provider when you attempt to log in, so landing on that page is expected behavior. If you're responsible for configuring it for your organization, the Claude Help Center article "Set up single sign-on (SSO)" covers the setup.